At month end, the owner of a pet-insurance quoting service wants two numbers: the tokens the company consumed on Claude and the amount they cost. Her backend developer has been adding up values from application logs, and the total misses whatever the other teams built.

The Usage and Cost Analytics API is the one to call here. It tracks token usage and costs for the organization, so both numbers come from one API, and it serves Claude Console organizations and Claude Enterprise organizations alike.

A Claude Enterprise organization can call it with an Analytics API key. That is an Enterprise Admin API key with the `read:analytics` scope, which the primary owner creates on the API settings page in claude.ai. The Claude Code Analytics API is a separate API with a different job: it reports daily Claude Code productivity metrics for each user.